**Listing agents, or the versions of one agent, in Go**

Whether a program lists agents (GET /v1/agents) or the versions of a single agent (GET /v1/agents/{agent_id}/versions), the beta Bedrock namespace of anthropic-sdk-go answers with the same element type. Both results are a `*pagination.PageCursor` holding `anthropic.BetaManagedAgentsBedrockAgentListItem` values. The first listing comes from `client.Beta.Bedrock.Agents.List`, and the second comes from `client.Beta.Bedrock.Agents.Versions.List`.

```go
var listParams anthropic.BetaBedrockAgentListParams
agents, err := client.Beta.Bedrock.Agents.List(ctx, listParams)

var versionParams anthropic.BetaBedrockAgentVersionListParams
versions, err := client.Beta.Bedrock.Agents.Versions.List(ctx, agentID, versionParams)
```